Sofia wants to add an optional field to a Model Context Protocol (MCP) add-on that her team relies on. She has been messaging the people who oversee the whole protocol and wonders whether she must wait for their sign-off.

She doesn't need it. Changes to an MCP extension are approved by its Extension Maintainers and don't require Core Maintainer review. Each extension has at least one Extension Maintainer listed in the repository's `MAINTAINERS.md`, which tells Sofia whom to ask.

One exception applies: a stage change, such as Experimental to Beta or Beta to Stable, is approved by a Core Maintainer. The stage also limits what Extension Maintainers can let through and when. An Experimental extension may change anything at any time, a Beta extension prefers additive changes, and changes to a Stable extension take effect only with a new core protocol revision.